Tomasz is writing a kiosk program for a hotel's meeting room. When the kiosk enters a call, it should connect to computer sound and silence its own microphone straight away, but he doesn't know which user number refers to the kiosk itself.

In the Zoom Windows Meeting SDK, basic audio is a Level 2 feature, meaning its controller is one step below the meeting service and is fetched after joining. The Zoom plugin's singleton hierarchy guide gives this example:

```cpp
// Get controller
IMeetingAudioController* audioCtrl = meetingService->GetMeetingAudioController();

// Use it
audioCtrl->JoinVoip();
audioCtrl->MuteAudio(0, true);  // 0 = self
```

`JoinVoip()` joins the VoIP audio, and `MuteAudio(0, true)` mutes the local participant because a user ID of 0 means self. The guide also warns that controllers return `nullptr` when not in a meeting, so Tomasz should get `audioCtrl` only after the `MEETING_STATUS_INMEETING` callback.